An engineering manager at a travel company runs two products on the Claude API, plus a test environment for each. She wants to know what each one costs instead of looking at a single combined total.

Workspaces in the Claude Console are the control for this. The Claude Console offers controls to organizations and developers building on the Claude Platform, and Workspaces separate API usage by product, team, or environment. A workspace has its own line in cost and usage reporting.

The manager can divide her usage along whichever of those lines suits her, for example by product or by test versus production, and read the costs separately. Anthropic's August 2026 cost guide points developers to docs.claude.com for Workspaces documentation.